`EnvironmentWorker` exists in three SDKs: Python, TypeScript and Go. In Claude Managed Agents (beta), it is the worker with which you register custom tool implementations (tools your own code runs) for a self-hosted sandbox. You pass a custom tool alongside the built-in toolset through the worker's tool factory. Python and TypeScript name that factory `tools`, while Go names it `ToolsFunc`. The other SDK languages do not include the class.